**Worked example: creating a credential in a Bundle with the Claude API beta**

A developer is adding a credential to a Bundle, the object that holds credentials in the Claude API beta. Four attempts fail, each with a different error code.

The first attempt is sent over a slow connection and returns HTTP 400 with `request_body_timeout` (details: `BetaRequestBodyTimeoutErrorDetails`). The body did not finish arriving in time, so nothing was done. The remedies are a smaller body or a faster connection, and the developer moves to a faster one.

On the second attempt the response is HTTP 400 with `credential_host_not_allowed` (details: `BetaCredentialHostNotAllowedErrorDetails`). One of the hosts in the request is a host that no credential may reach. The developer takes it out of the request.

The third attempt returns HTTP 409 with `credential_already_exists`. Another credential of the Bundle has the same `allowed_hosts` and `path_prefixes`. The `BetaCredentialAlreadyExistsErrorDetails` object points to it, shown here with the identifier shortened:

```json
{
  "credential_id": "apc_...",
  "error_code": "credential_already_exists"
}
```

The `credential_id` string is the identifier of the existing credential, and it starts with `apc_`. The developer changes `path_prefixes` so the two no longer match.

The fourth attempt ends in HTTP 400 with `credential_limit_exceeded` (details: `BetaCredentialLimitExceededErrorDetails`). The Bundle already holds as many credentials as it can. Only a create returns this code, and a create is what the developer has been sending.